**Q: My app runs one search before calling Claude, and it misses articles on questions like "My blender broke. Can I return it, or is it covered by the warranty?" Is there another way to set this up?**

There is. Instead of searching before calling the Claude API, your app can give Claude a tool that searches your help center. The work is then divided: Claude decides when to search and writes the search terms, and your app runs each search. For the blender question, which needs articles on two topics, Claude can search for returns and then search again for the warranty. Expect some extra waiting, because each search Claude asks for means your app sends another request containing what the search found.